**Non-localhost values for `url` in `.claude/launch.json`**

A `url` in Claude Desktop's `.claude/launch.json` that points somewhere other than `localhost`, a `*.localhost` subdomain, `127.0.0.1`, or `::1` is handled as an external address. Unlike a localhost value, it may include a path. The Code tab sends it through the same site approval as a new site that Claude opens in the preview. If your organization has policies that restrict external sites in the preview, they still apply to this address.